# Five misconceptions about Claude model versions

**"The newest Opus and Sonnet share every requirement."** They differ on data retention. Claude Opus 5.6 requires 30-day retention unless Anthropic has authorized the organization to use it with zero data retention. Claude Sonnet 5.6 does not require retention.

**"Thinking cannot be switched off on Claude Sonnet 5.5."** The belief comes from the 400 error that `thinking: {type: "disabled"}` produces on that model. Thinking, the model's reasoning before an answer, can still be turned off by sending `thinking: {type: "between_tools"}` at effort `high` or below.

**"Every Opus 4 model accepts a manual thinking budget."** Claude Opus 4.7 and Claude Opus 4.8 support adaptive thinking only, and both `budget_tokens` and the sampling parameters are removed from them. Claude Opus 4.7 is an older but highly autonomous model with a 1M context window, strong on long-horizon agentic work, knowledge work, vision and memory.

**"A 128K output limit means any request can use it."** Claude Opus 4.6 has 128K max output tokens, yet large outputs on it require streaming. This older Opus has a 1M context window and supports adaptive thinking, the recommended mode.

**"Claude Opus 5 costs more than Claude Opus 4.8 and tops the whole lineup."** Both halves are wrong. Claude Opus 5 is a drop-in upgrade with the same feature set at the Opus 4.8 price of $5 input and $25 output per million tokens. It is a step-change over Opus 4.8 for complex agentic coding and enterprise work, strongest on deep reasoning, agentic and long-horizon work, and test-time compute scaling. That price is half the cost of Claude Fable 5.1, but the Fable models remain the highest-capability tier.